Nkechi joins a project whose instructions for coding agents already live in `AGENTS.md`. Claude Code has been following them well. She then creates a small `CLAUDE.local.md` for her personal preferences, and Claude appears to lose track of the project's conventions.

The cause is how Claude Code chooses its instruction files. When a repo already has an `AGENTS.md`, Claude reads it until someone adds a `CLAUDE.md` or a `CLAUDE.local.md`. Either file ends that behavior, so even a personal one counts.

To have Claude read both, she imports `AGENTS.md` into the file she added, in her case `CLAUDE.local.md`. A teammate who later adds a shared `CLAUDE.md` would import `AGENTS.md` there in the same way. A team that is happy with `AGENTS.md` alone can add neither file, and Claude keeps reading it.